Token charges for a freight-scheduling agent came out 10 percent above what the developer calculated from the model's listed prices. The agent is built on Claude Managed Agents, and its `model.inference_geo` is pinned to `"us"`. That setting triggers the data residency multiplier: tokens consumed by sessions running that agent are billed at 1.1x the standard rates. US-only inference on the Messages API carries the same multiplier.

To correct the estimate, the developer multiplies token costs by 1.1. On Claude Opus 5.6, 50,000 input tokens cost $0.20 USD at the standard $4 per million, and $0.22 USD when `model.inference_geo` is `"us"`. These figures don't cover Amazon Bedrock, where AWS bills Claude Managed Agents usage.